Logging a clickable address next to each new Claude Managed Agents session requires two values. One is the session ID. The other is a workspace segment, which is the word `default` if the API key belongs to the Default workspace and the workspace ID if it belongs elsewhere. Placed into `https://platform.claude.com/workspaces/<workspace>/agents/sessions/<session ID>`, they form the session's trace link, as in this PHP example.

```php
$workspace = 'default'; // use the workspace ID if the key is not in the Default workspace
echo "https://platform.claude.com/workspaces/{$workspace}/agents/sessions/{$session->id}\n";
```